**`sent_at` on a `poll_event` delivery**

`sent_at` gives the time an event was sent to a remote session. It belongs to the `delivery` object of type `poll_event` in the Claude Compliance API's remote session messages response. The value is an RFC 3339 string as the server recorded it. For a Slack message, it is the moment the message was posted. For an event from a source the session subscribed to, it is the moment the event was delivered. The field is null when the server recorded no time.